Code Review, listed as a research preview in Delba de Oliveira's July 22, 2026 Claude Code article, is a managed multi-agent service. It runs an automated review pass on pull requests (PRs) in the repos where it is enabled. A developer can fix a finding manually and push. The other option is to close the loop by commenting @claude on the finding, which works only if GitHub Actions is already set up and configured.